**We just spun up a second Google Cloud project for customer traffic in another product line. The first one's already linked to Anthropic. Covered?**

No, a link covers only the project or account it was made for. When you use Anthropic user profiles (the IDs you send to separate each end customer's traffic) on Claude Models on Google Cloud (Google managed) or Amazon Bedrock, link each Google Cloud project or AWS account that sends requests with user profile IDs. Your new project will send them, so it needs its own link. Your company's own usage belongs in a separate account or project, and that one needs no link. Before linking, note that you can't unlink it yourself and that linking can change the project's access.